Follow-up tasks and service-level agreement (SLA) timers can be triggered from text messaging in Zoom Phone. For that purpose, the Zoom Phone skill in the partner-built Zoom plugin for Claude pairs `zoomphonesms://` with Smart Embed SMS events. The pattern is named SMS Follow-Up Automation and is one of eight high-level scenarios that the skill lists in Anthropic's `knowledge-work-plugins` repository on GitHub.